A bioinformatics programmer has written a small tool server that lets Claude work with files on her lab colleagues' laptops. Most of those colleagues have never installed Node or Python, and she does not want to walk each of them through setting up a development environment.

The format for this is MCPB. An MCPB is a local MCP server packaged together with its runtime, the software needed to execute it. Each colleague installs one file, and the server runs without Node, Python or any toolchain on their machine. The `build-mcpb` skill in Anthropic's mcp-server-dev plugin describes MCPB as "the sanctioned way to distribute local MCP servers." The same skill also ranks it as the secondary distribution path, intended for servers like hers that must run on the user's own machine.